**What do vaults actually save me from building?**

*I've run multi-tenant systems for years. Before I adopt Managed Agents vaults, I want to know what work they take off my plate.*

A vault in Managed Agents is a per-user credential container, registered once and referenced by ID on that user's sessions. It gives you three things. You don't operate a secret store of your own for those credentials. You don't pass tokens along on every request. And the audit trail is tied to the vault, so you always know which end user an agent was acting for. To connect that trail to your own records, you would typically store your internal user ID in the vault's `metadata` dict when you create it.